Nadia manages a startup's Team plan and notices a mismatch. A teammate's direct message with Claude in Slack shows more model choices than she sees in the admin settings, and she suspects a broken configuration.

This is how Claude Tag behaves where the `availableModels` allowlist from Claude Code server-managed settings doesn't apply. That covers the Team plan and the Enterprise organizations in which the allowlist isn't applied.

In those organizations, Claude offers the full Claude Tag model list of the organization, both when someone asks it to switch and in the model selector for direct messages. It also starts sessions on a scope's **Model** setting without checking that model against the allowlist. (A scope is a channel, a workspace, or the organization.) The **Model** picker in admin settings still lists only allowed models, which explains why Nadia's list is shorter.